`onFailure` is a field of `mcp_tool` hooks in the `Settings` type of the Claude Agent SDK for TypeScript, added in version 0.3.328. It deals with the case where the hook's own call fails. When the value is `"block"`, the failed hook blocks the action that it guards. The field in a hook's settings looks like this:

```json
"onFailure": "block"
```